Whether two Claude models in one route may use different prompts or tools depends on how they treat each other's thinking blocks. If the receiving model cannot read the other's blocks, nothing about them is compared. If the blocks hold no conversation record in their `signature`, as observed with Claude Opus 5, the request passes too. The remaining case fails: both models verify the preceding conversation and one reads the other's blocks, which were minted under a different `system` or tool set. That verification is the prefix check of preserved thinking, and the result is a prefix break.